**Q: A colleague said I can put as many files as I like in a Zoom Scribe manifest and stack up dozens of glob filters. True?**

No, both are capped. The Scribe API reference in the Zoom plugin, a partner-built plugin in Anthropic's knowledge-work-plugins repository, records the current limits it observed in Zoom's sources. A batch manifest for Zoom AI Services Scribe holds at most 1000 file URIs. The `include_globs` filter accepts at most 10 items, and `exclude_globs` also accepts at most 10. These fields belong to the `input` object of `POST /aiservices/scribe/jobs`, as `manifest`, `filters.include_globs` and `filters.exclude_globs`.